# MCP tool search in Claude Code

Every tool that a Model Context Protocol (MCP) server offers has a definition, and definitions take up room in the context window once they are loaded. *Tool search* is the Claude Code mechanism that keeps this cost low. It is enabled by default, and it defers each tool's definition until Claude needs that tool. At session start, only two things load: the names of the tools and each server's instructions. Connecting additional MCP servers therefore has minimal impact on the context window.

Claude Code sets no fixed cap on how many tools one server may provide. The practical ceiling is the context window budget.

Deferral gives extra weight to the *server instructions* field, which the server's author writes. Those instructions help Claude work out when to search for that server's tools, much as skills work. Clear instructions cover three points:

* the category of tasks that the tools handle
* the moments when Claude should search for them
* the key capabilities that the server provides

One platform is an exception. Microsoft Foundry deployments hosted on Azure don't support tool search and reject it server-side. Claude Code detects the rejection and falls back to loading MCP tools upfront for that deployment. Setting `ENABLE_TOOL_SEARCH` does not change the outcome, because the refusal comes from the deployment itself and not from a Claude Code setting.